**Pursuit and the timing of public sector sales**

Pursuit is a plugin in the Claude marketplace on claude.com, where it carries the tagline "Find & Win Public Sector Opportunities Early". Its intended users are sellers and go-to-market (GTM) teams, the groups that bring a company's products to customers, when those customers are in the public sector.

The plugin's premise concerns the request for proposals, or RFP, the document in which a government invites vendors to bid. Pursuit's marketplace listing argues that by the time a government RFP is posted, it is usually "wired for a vendor who has been in the room for months". The listing says this favors relationships over merit.

Pursuit's answer is to find demand earlier. The company says it surfaces verifiable buying intent 6-18 months before a solicitation, such as an RFP, exists, and that this helps sellers generate more pipeline. In sales, pipeline is the set of prospective deals that a team is working on.

The evidence of intent comes from monitoring. By its own account, Pursuit watches 170,000+ public sector entities across four kinds of material: council meetings, budget documents, strategic plans and FOIA procurement data, where FOIA stands for the Freedom of Information Act. Pursuit says it surfaces buying signals, meaning indications that an entity intends to purchase something, from this material and delivers them to GTM teams.